# Order of operations: Compliance API, approval, CMEK and Admin API key

Setting up Access Transparency alongside a customer-managed encryption key (CMEK) involves a few steps whose order matters. Access Transparency records views of covered content by Anthropic personnel as `anthropic_access` activities on the Compliance API Activity Feed. The table lists the dependencies.

| Do this first | Before this | If the order is reversed |
| --- | --- | --- |
| Turn on the Compliance API | Attaching a CMEK | Anthropic can refuse to attach the key |
| Confirm approval for Access Transparency | Attaching a CMEK | Anthropic can refuse to attach the key |
| Turn on the Compliance API | Creating an Admin API key for the feed | The earlier key can't read the feed |
| Turn on the Compliance API | Reading events | Events can't be read |

The approval comes included with Enterprise Frontier Safeguards and with Enterprise Data Controls. An organization that has neither asks its Anthropic account representative. Holding the approval is only a prerequisite, since by itself it does not switch Access Transparency on.

For the third row, a Compliance Access Key is the alternative credential for reading the Activity Feed.

One thing has no such dependency. Anthropic records Access Transparency events regardless of whether the Compliance API is on. Switching the API off removes the ability to read them, and the feed returns the events from that period after the API is switched back on.

Organizations whose CMEK is already attached are outside this sequence. An attached key is no evidence that Access Transparency is active, because it might not be on. The Anthropic account representative is the person to ask.